**Keeping a reminder apart from tool output**

Two user messages in a row are acceptable to the Messages API, so a reminder can follow `tool_result` blocks in a message of its own and never be mixed in with tool output. Anthropic compared this shape with placing the text beside the results as a sibling block, and Claude Haiku 4.5 and Sonnet executors behaved equivalently under both. The separate message is the recommended form for the mid-conversation nudge, which prompts an executor model to call the beta advisor tool and consult a higher-intelligence model.